**Two Claude Tag Bundles apply to our Slack channel, each with about 150 plugins. Each is under 200, so a session gets all 300, right?**

No. The 200 figure also applies at the session level. A Claude Tag session loads a maximum of 200 plugins counted across every Bundle that it uses, and once it reaches 200 it loads no more. If your two lists don't overlap, 100 of those plugins won't load.

Keep this apart from the request limit in the Claude Tag API (beta, for Claude Enterprise organizations only), where a request that adds a plugin can hold at most 200 distinct IDs. Staying within that request limit for each Bundle doesn't raise the session's total.